A Python back end for a trivia-night question writer crashes with a missing-key error for some pubs, right after they approve Claude billing. The parser reads `refresh_token_expires_in` from every token response.

In Claude Platform OAuth (beta), that field is conditional. A `billing:attribution` connection, which bills the customer's Claude organization, returns a `refresh_token` only when the customer approved the `offline_access` scope. `refresh_token_expires_in`, the seconds until that token expires, is absent when there is no refresh token. The Python code should treat both as optional:

```python
refresh_token = body.get("refresh_token")
refresh_ttl = body.get("refresh_token_expires_in")
```

If the app needs refresh tokens, its authorization request should set `scope` to `billing:attribution offline_access`. On a billing connection, `offline_access` can be sent only together with `billing:attribution`.